**Looked up a channel by its Slack ID, got nothing, and it's not in the lists either. Whose settings does it use?**

It uses its workspace's settings. The Claude Tag API (beta, Claude Enterprise organizations only) lists just the Slack channels that are set up. A channel that is absent hasn't been set up, so it stores no settings of its own and follows its workspace. To see what applies, read the workspace with inherited values, which also brings in your Slack defaults, the organization-wide values set in claude.ai. If your organization connected a Slack Enterprise Grid, try the Grid's ID before you conclude that the channel is missing, because some channels are stored under that ID.